Who a demand letter is addressed to and who really reads it are recorded separately: the counterparty's name, entity and address on one hand, and on the other an audience such as the general counsel, the CEO, an individual or in-house legal. Also noted are the sending company (and which entity, for a multi-entity group) and the relationship, chosen from `customer | vendor | ex-employee | competitor | third-party | other`. The demand-intake skill in Anthropic's claude-for-legal litigation-legal plugin gathers all this under its parties question.